# Two engineers discuss what Claude should look at

Priya and Tomás are tuning an agent on `claude-fable-5-1` that updates listings on a web dashboard through the browser use tool (`browser_toolset_20260801`). Their executor, the code that runs Claude's browser calls, sends a screenshot after every action.

**Tomás:** Can we drop most of these screenshots?

**Priya:** Yes. Claude typically finishes a batch, meaning a turn of several calls, with its own observation: `screenshot`, `read_page` or `get_page_text`. If we want to spare a round trip, we attach one fresh screenshot or accessibility tree as an extra content block on the last result. The exception is a tab-management call like `close_tab`, whose result must be exactly one `browser_state` block, so the observation moves to the last result of another kind.

**Tomás:** Tree or screenshot?

**Priya:** Tree first. Reading a typical page's tree often costs fewer input tokens, and it gives Claude references like `ref_4` that it can act on immediately. For the long settings page, `read_page` with `filter: "interactive"` or a container's `ref` narrows the output to a focused subtree.

**Tomás:** The dashboard reflows whenever a notice appears.

**Priya:** That favors references. They survive layout shifts that make pixel positions fragile, and they work on controls that are hard to click with a pointer.

**Tomás:** The floor-plan editor is a canvas, and the map sits in a cross-origin iframe.

**Priya:** Those often have no useful node, like embedded video, remote-desktop surfaces and heavily virtualized lists. Claude falls back to `screenshot`, `zoom` and coordinate clicks there, and our executor resolves which frame the coordinate lands in. Screenshots also stay for checking photos, layout or rendering state.

**Tomás:** Who picks the style?

**Priya:** Claude switches based on what the page exposes. Our prompt and what we return steer it.